Financial projections need business context, company and competitive charts need data, and an assembled report needs its Company 101 sections. Within one equity-research workflow, a single document supplies all three: the context goes to Task 2 (Financial Modeling), the data goes to Task 4 (Chart Generation), and the Company 101 text is copied verbatim into Task 5 (Report Assembly), for which the document is the foundation. It also works by itself as a company analysis. That document is the output of Task 1, Company Research, in the initiating-coverage skill of Anthropic's `anthropics/financial-services` GitHub repository.